While writing a typed client for her logistics company, Mei assumes that asking the Claude API for its batch jobs will return a bare array. Her parser fails on the first response, and she needs the real shape before she defines her data structures.

The response of List Message Batches (`GET /v1/messages/batches`) is an object with four fields. The `data` field is an array of `MessageBatch` objects and holds the batches themselves. The `first_id` field is the first ID in `data`, and `last_id` is the last ID in `data`; each is a string or null, so her types must permit null for both. The `has_more` field is a boolean that says whether more results exist in the requested page direction. Mei reads the batches from `data` and keeps the other three fields for paging.